A user who asks a chat app "Define quantum computing" soon sees Claude's answer appear on screen. In a typical application built on Amazon Bedrock, that answer does not travel straight from AWS Bedrock to the browser. AWS Bedrock returns the generated text in an assistant message to the component that made the request, and that component passes it on to the browser. The component doing the forwarding is the application's own server.